**What a usage row measures and how rows are ranked by default**

By default, Get Token Usage By Dimension ranks on the combined count of every token type, because the default `order_by` is `total_tokens`. Input is also itemized three ways: `uncached_input_tokens`, `cache_read_input_tokens` for reads from the cache, and `cache_creation` for tokens used to create cache entries. Generated tokens are in `output_tokens`, the request count is in `requests`, and web searches are counted in `server_tool_use.web_search_requests`. All of these live in each row's `usage` object in the response of `GET /v1/organizations/analytics/usage`, a beta Claude API endpoint that organizations with HIPAA readiness enabled cannot use.